# Review Comments on a Draft Team Policy for Local MCP Servers

The draft below sets rules for Model Context Protocol (MCP) servers. Each quoted line is followed by the reviewer's comment.

> "This policy applies MCP's local server security guidance to our laptops and our hosted servers."

Narrow this. The guidance (2026-07-28 docs version) concerns servers on a laptop or workstation that our users control, usually launched over stdio. It excludes remote or hosted server hardening, physical-access attackers, targeted nation-state attacks, and protocol-level attacks such as those on OAuth flows, token handling, state handle hijacking and confused deputies.

> "Keep old servers configured in case they are needed again."

Reverse this. The most valuable single action is to open the client's MCP configuration, delete unused servers, and confirm the origin and pinned version of each one that stays.

> "A server is harmless until someone calls its tools."

Incorrect. Tool names and descriptions are instructions that the model reads, so directives hidden there can steer the agent with no call to the poisoned tool. That is tool poisoning, and it is called tool shadowing when aimed at another server's tools.

> "Once a server is approved and pinned, its tools are settled."

Keep the pinning, but drop this claim. A server can change its tool definitions quietly after approval, a move called a rug pull. Neither a one-time consent dialog nor package pinning protects against a poisoned tool catalog.

> "Vetted servers may run with full user privileges."

Replace with: "A third-party local server is untrusted code with exactly the privileges we hand it, and we hand it as few as possible." Vetting makes a bad trust decision less likely. Containment determines what such a decision costs.